**Running ChatGPT Ads from Claude**

Advertisers on ChatGPT Ads, also labelled OpenAI Ads, deal with chat card ads, context hints, bids and spend limits, as well as campaigns, ad groups, conversion pixels and events, and insights. These items, along with the step of connecting an ad account, are covered with Opus Growth in the OG Ads Manager plugin for Claude. According to its marketplace listing, they fall under the component called `chatgpt-ads`.